Whether a team reaches Claude through the Claude API, Claude Platform on AWS, Claude Models on Google Cloud (Anthropic managed), or Amazon Bedrock, it can move a custom agent loop to Claude Managed Agents. Availability is beta on all four. Developers on Amazon Bedrock can't follow the general migration steps exactly as written, because some parts don't apply; the guide to start with is Claude Managed Agents for Amazon Bedrock.